The FHIR connector in the anthropics/healthcare GitHub repository ships bundled inside the healthcare plugin, under `plugins/healthcare/servers/`. It is not kept in the repository's top-level `servers/` directory, which is meant for customer-hosted MCP (Model Context Protocol) server source and has nothing in it yet. The README of that top-level directory directs readers to the plugin's path for the connector.